An architecture firm revoked an encryption key that it manages itself. The following morning, its internal library of engineers' Claude transcripts stopped updating, and the log keeps promising that content will be back shortly.

The promise doesn't hold in this case. In organizations that use customer-managed encryption keys, the Compliance API endpoint `GET /v1/compliance/apps/sessions/local/{session_id}/messages` (local sessions run on users' machines) returns a 503 of type `overloaded_error` for every page holding content that the key cannot decrypt. The message is "Captured content is temporarily unavailable. Try again shortly." A disabled, revoked, destroyed or unreachable key all produce it.

The error lasts as long as the key cannot be used, so backoff alone won't clear it. Stop walking that organization's transcripts and look at the key's status in your key management service.